Infrastructure for a chess coaching platform is managed entirely by scripts, with one manual exception: someone clicks through a web page to set where each new Claude workspace may run the model. The platform engineer wants that step scripted too.

The Claude Admin API handles it. Two fields go inside the `data_residency` object of a Create Workspace or Update Workspace request. `allowed_inference_geos` lists the geographies where the workspace may run model inference, and `default_inference_geo` is the fallback for requests that omit `inference_geo`:

```json
{
  "data_residency": {
    "allowed_inference_geos": ["us", "global"],
    "default_inference_geo": "global"
  }
}
```

In an Update Workspace request, a field that is left out keeps its current value, so a later script can send only `default_inference_geo` and leave the allowed list intact. The default has to be among the allowed geos. These settings are not configurable on Claude Models on Google Cloud (Anthropic managed).